A warehouse robotics company has six agents in Claude Managed Agents, and two of them were configured with `speed: "fast"` on Claude Opus 4.8. The team tuned its prompts for that model and does not want to switch yet.

Fast mode was removed for Claude Opus 4.8 on November 30, 2026, and each agent that set `speed: "fast"` on that model needed an update. Staying on the model takes these steps for both affected agents:

1. Update the agent with a `model` object that leaves out `speed`.
2. In that same object, repeat the settings that the team wants to keep.
3. Note that the update creates a new agent version.
4. To use the new version, make the same changes that apply when a model is retired.

The fourth step matters because creating the version and using it are separate actions.